**The abstain threshold in math-olympiad**

The abstain threshold is the point at which the math-olympiad skill stops trying to repair a proof and abstains; the plugin prefers saying "no confident solution" to bluffing. It is counted in consecutive failed revise cycles. Haiku and Sonnet both abstain after 3 such failures in a row, while Opus is allowed 5. The reason `model_tier_defaults.md` gives for the Opus value is "trust the model's ability to eventually fix." math-olympiad is a Claude Code plugin in the anthropics/claude-plugins-official repository.